**We run a shared gateway in front of several MCP servers. Can it fetch a server's prompt list once and hand the same copy to callers who use different credentials?**

Yes, provided the server marked the result as public. In Model Context Protocol (MCP) version 2026-07-28, a `prompts/list` result with `"cacheScope": "public"` declares that it holds no user-specific data. Any client or intermediary, including a shared gateway or a caching proxy, MAY then store that response and serve it across authorization contexts. The permission is tied to that value. When the result says `"cacheScope": "private"`, your gateway MUST NOT share the cached copy across authorization contexts.